For agent-to-agent use cases, such as GitHub Coding Agent or Atlassian Rovo, the Dynatrace MCP Server plugin in the Claude marketplace is no longer the package to use, since it is deprecated and not maintained anymore. Its listing gives a replacement for these cases at https://www.dynatrace.com/hub/detail/dynatrace-mcp-server/. The product it tells users to adopt there is the Dynatrace Remote MCP Server.